A startup founder asks an agent to scaffold a new project, and several databases would serve equally well. Devon, the developer behind the agent, had planned to scan Claude's text output for question marks and open a dialog whenever one appeared.

The Claude Agent SDK has a built-in tool for this case. When Claude needs more direction on a task with multiple valid approaches, it calls the `AskUserQuestion` tool. The tool's input holds Claude's questions as multiple-choice options, so Devon has structured data to work with and no prose to parse. His application has two jobs: display the options to the founder, and return the founder's selections to Claude. The call reaches the application through the `canUseTool` callback (`can_use_tool` in Python), which he passes in the query options. The tool call waits until that callback returns, and Claude then continues with the founder's choice.